# How to write and run a first test for a Claude Code mod

A Claude Code mod handles events through hooks, and `claude plugin test` lets you check those hooks from your shell. A test loads the mod, sends it events as Claude Code would, and inspects what the hooks did. It needs no session, sign-in, or network, so a bug shows up before anyone meets it in a session.

The steps below test `first-mod`, a mod whose `tool.call` hook counts tool calls and whose `command.run` hook reports the count for `/tally`.

**1. Create the file.** Its name has to end in `.test.ts`, and it can sit anywhere in the plugin directory. Import the test kit, a test library, from `claude-code/testing`. Include at least one `test()`, because a file without one fails the run with `declares no test(): nothing ran`.

**2. Write the test** in `first-mod/tests/first-mod.test.ts`:

```typescript
import { expect, test } from 'claude-code/testing'

test('/tally reports the tool calls the mod has seen', async ($, on) => {
  on('tool.call', () => ({ result: 'ok' }))

  await $.tool.call({ tool: 'Bash', command: 'ls' })
  await $.tool.call({ tool: 'Read', file_path: 'README.md' })

  const answer = await $.command.run({ command: 'tally', args: '' })
  expect(answer.text).toBe('Claude has made 2 tool calls since this mod loaded')
})
```

The `on` line registers a stub, which answers tool calls in Claude Code's place. Both calls pass through the mod's `tool.call` hook and end at that stub, so `ls` never executes and `README.md` is never read. `answer` holds the object that the `command.run` hook returned.

**3. Run it** from the `first-mod` directory:

```bash
claude plugin test
```

**4. Read the result.** The output lists each test by name with whether it passed. A failing test makes the command exit with status 1, which suits CI. Status 1 also results when your own mods can't load in that shell; the command then prints a line starting `claude plugin test: hooks modules are turned off`, with the reason.